A contract-drafting agent has several code paths that might quietly rewrite its system prompt or trim old messages between turns. The team wants to find those edits in real traffic before turning on stricter validation of Claude's earlier reasoning.

The `thinking-binding-controls-2026-08-01` beta header on the Claude API gives them the signal. With it, `input_transformations` can contain an entry of type `thinking_mismatch_allowed`, added on September 14, 2026. Such an entry names a thinking block that failed the prefix check but reached the model unchanged, because the API didn't enforce the check on that request.

These entries help locate edits to `system`, `tools`, or earlier messages. The team sends the header, logs every `thinking_mismatch_allowed` entry, and traces each to the code path that changed the request. After fixing those paths, they enforce the check with `prefix_mismatch_behavior`.